**Q: What's the usage cap per seat on Claude Enterprise? A colleague at another company says they have limits.**

It depends on which kind of Enterprise plan you have. Usage-based Claude Enterprise plans, including the single Enterprise seat, have no plan-level or seat-level usage limits. They also include no token allowance, because usage is billed on actual consumption at standard API rates instead of being capped at a fixed amount. The exception is a seat-based Enterprise plan with Standard and Premium seats, where usage limits do apply, and that may be what your colleague's company has. Admins on usage-based plans can also set their own spend limits to manage costs.